# Self-test: PHP tools for the Claude tool runner

These four questions concern the tool runner in the Anthropic PHP SDK, a beta helper that executes Claude's tool calls and returns the results automatically.

**1. In this `get_weather` schema fragment, which parameter can be omitted?**

```php
'properties' => [
    'location' => ['type' => 'string'],
    'unit' => ['type' => 'string', 'enum' => ['celsius', 'fahrenheit']],
],
'required' => ['location'],
```

*Answer.* `unit` is optional because the `required` list doesn't contain it. The `enum` does a separate job, which is declaring `celsius` and `fahrenheit` as the allowed values.

**2. A tool adds two inputs. How should its closure return the total?**

*Answer.* It casts the number to a string: `fn (array $input): string => (string) ($input['a'] + $input['b'])`. An array result goes through `json_encode([...])` instead. A returned string becomes a single text content block. Other SDKs encode first as well. Java writes `BetaToolResultBlockParam.Content.ofString(String.valueOf(input.a + input.b))`, and Ruby uses `.to_s` or `JSON.generate({...})`.

**3. Which named arguments start a run with Claude Opus 5.6?**

*Answer.* The call takes `maxTokens`, `messages`, `model` and `tools`. `Model` is imported from `Anthropic\Messages\Model`, and `$calculateSum` is a `BetaRunnableTool`.

```php
$runner = $client->beta->messages->toolRunner(
    maxTokens: 1024,
    messages: [['role' => 'user', 'content' => "What's 15 + 27?"]],
    model: Model::CLAUDE_OPUS_5_6,
    tools: [$calculateSum],
);
```

**4. How does a script tell Claude's prose from a tool call?**

*Answer.* It tests each block in `$message->content` with `instanceof`. An `Anthropic\Beta\Messages\BetaTextBlock` holds prose in `$block->text`. A `BetaToolUseBlock` from the same namespace gives the called tool in `$block->name`.